**Case study: a two-location retailer on Square**

Consider a retailer with two locations who uses Anthropic's Small Business plugin and has connected Square, PayPal and Gusto. The plugin's connector map governs how skills treat these tools.

**Stock planning.** `inventory-planner` needs Shopify or Square for its connected path, so Square qualifies. The map lists Square as holding orders with line items, a catalog with images, inventory counts, payments and payouts. With neither storefront connected, the skill would work from a sales and stock CSV.

**Reading payments.** Square returns payments for one location per call, so a skill iterates over the retailer's locations. Payout data may not appear, because payouts can be structurally absent on a production account.

**Counting revenue.** Square serves here as the storefront and PayPal as a payments connector. Under the map's rule, an order and its settlement are one sale. The owner names one connector as the source of record, revenue comes from that one, and the other supplies timing, fees or stock.

**Payroll.** Gusto satisfies `payroll-prep`, which requires Gusto or QuickBooks Payroll. A ledger with a write path is optional and is used for the journal post. Without a payroll connector, the skill converts a timesheet upload into a validated run sheet.

**Adding ledgers later.** If the retailer ends up with two ledgers connected, skills read both, one is named the source of record for totals, and their figures are never summed.